A proxy or firewall rule that blocks traffic, a required domain missing from the allowlist, or a machine below the minimum OS version can each get in the way of an enterprise Claude Cowork deployment. Problems of this kind, on endpoints and on the network, cause deployment trouble more often than anything else. Admins rule them out in the planning step of confirming endpoint and network prerequisites.